**Cloud sandbox versus your worker: installed software**

A cloud sandbox in Claude Managed Agents (beta) is a Linux container that Anthropic runs, and it comes with preinstalled runtimes and packages. A self-hosted sandbox starts from a different rule: it has whatever your worker provides. The worker is the program you run to carry out the agent's bash and file tool calls on your machines. A language runtime or package that the worker doesn't supply isn't there for the agent to use.